Three to five key pillars, each 200-300 words long, carry the central argument of a report assembled with Anthropic's initiating-coverage skill. The pillars open with a key statistic, put a number on the financial impact and include a timeline, within a total of 800-1,200 words. This is the Investment Thesis, which begins the synthesis sections in Step 4 of Task 5 of the skill, published in the anthropics/financial-services repository's equity-research plugin.